The fsi-strip-profile skill, which Anthropic publishes in the investment-banking plugin of anthropics/financial-services, lists where Claude should look when researching a strip profile (a banking company profile). Its primary data sources are company filings, reached through BamSEC and SEC EDGAR and including "Item 1. Business" and MD&A (management's discussion and analysis), along with investor presentations and the corporate website. For news, it points to press releases from the last 90 days, M&A activity and guidance changes.